Building an access report for plugins in Claude Enterprise requires checking ownership first, because the owner determines which read to make. If the organization owns the plugin, the answer is at `GET /v1/organizations/plugins/{plugin_id}/installation_settings`. If it is a member's own plugin, `GET /v1/organizations/plugins/{plugin_id}/shares` reveals who that member shared it with. The Plugins API calls these resources installation settings and shares. A report can display shares, but it cannot alter them through the API, which only reads them.